**Q: What does Anthropic watch in production to tell whether its analytics agent is healthy?**

As of its June 2026 write-up, Anthropic's data team continuously tracks two production signals for its Claude-based analytics agent, a practice it calls passive monitoring. The first is the share of agent queries that resolve through the semantic layer, the governed default path for data questions. The second is the share of responses that use correction language, such as "that's the wrong table" or "you're missing the fraud filter." Both signals feed a dashboard that is reviewed weekly alongside the offline pass rate, meaning the pass rate on the team's offline evals, which are simple question and answer pairs.